**Q: I expected the "telemetry destination created" event to list the workspaces we picked, but all I get is a `type`. Where are the workspace IDs?**

They are logged separately. In the Claude Compliance API feed (`GET /v1/compliance/activities`), the `workspaces` object of a `platform_telemetry_destination_created` activity records only the scope `type`:

- `"all"` covers every workspace of the organization.
- `"include"` covers the workspaces on the destination's list.
- `"exclude"` covers every workspace but those on its list.

Workspaces that the same request put on the list are recorded as workspace_added activities, whose type is `platform_telemetry_destination_workspace_added`. Those carry `telemetry_destination_id` and `workspace_id`, so you can match them to the creation event. Read them together with the scope type, because a listed workspace is covered under `"include"` and left out under `"exclude"`.